**What sorts of logic problems does `prompt-audit` actually flag?**

*Skeptical that a tool can find anything deeper than typos. Concrete examples?*

Claude Code's `/claude-api prompt-audit` finds rules that clash and scaffolding that fights the model. Run on a support-desk prompt targeting Claude Opus 5, it reported:

- One line saying to confirm before every refund, and another saying to process every eligible refund immediately.
- A demand for a complete recap alongside a three-sentence maximum.
- A `<scratchpad>` with "reason step by step," which is now a request parameter rather than prose.
- A mandatory 6-step procedure plus "investigate fully even when the ticket looks simple," which forced four tool calls on a "where's my package" ticket.